Every call in a bowling-league management app's admin script began returning `500` one evening, including the simple one that prints the registered Anthropic alert addresses:

```python
client = anthropic.Anthropic()

endpoints = client.beta.organization.webhooks.list()
```

This Python SDK call lists organization webhook endpoints, in beta on the Claude API. The company's default workspace uses a customer-managed encryption key, and Anthropic couldn't use it that evening. An endpoint depends on the key once the key encrypts any of its values. While the key is unusable, requests that need it fail, usually with a `500`:

- Get and delete requests fail for endpoints that depend on the key.
- List requests fail for all endpoints if even one depends on it.
- Create, update and replace-secret requests usually fail for all endpoints.

Registering a substitute endpoint is therefore unlikely to work during the outage. The real fix is making the key usable again.